**Q: Can I edit an existing Claude for Government admin API key so it also pulls usage data? It only gets audit events now.**

You can't. What an admin API key can read is set when the key is created, under **This key can read**, and the choice can't be changed afterward. The options are:

- **Compliance activity feed**, for the Compliance API (audit events)
- **Usage and cost reports**, for the Analytics API
- both of them together

Your current key has only the first option. To get usage data as well, create a new key with both options selected and move your tool to it, or create a second key with only **Usage and cost reports**.